**Back when Claude's Google Workspace integration came out, could anyone on a paid plan just connect their account, or did company users need IT involved?**

It depended on the plan. As of April 15, 2025, Anthropic offered the Google Workspace integration, which connects Gmail, Calendar and Google Docs to Claude, in beta to all paid users through profile settings. People on Team and Enterprise plans faced a prerequisite, though. Their plan admins had to enable Google Workspace access domain-wide first, and only after that could individual users connect their own accounts.